Bling MCP, which connects a Bling ERP account to Claude as a plugin in the Claude marketplace, lists Financial Health among its key capabilities. It gives users visibility into daily revenue summaries, accounts receivable and payable, and cash flow. Its tools on the financial side include:

```
createAccountPayable
createAccountReceivable
listAccountPayables
getAccountReceivableBoletos
getBordero
```